If Anthropic pauses or withdraws its approval of customer-managed keys for a user profile, a region stops short of applying the profile's encryption key control for Claude on Google Cloud's Agent Platform. The beta Get Google-Managed Data Controls endpoint of the Claude API reports this in the `status` map of the `cmek` control, where the region's entry has the `type` value `suspended`.